**What Claude Cowork is built to do**

Claude Cowork is Anthropic's agentic tool for knowledge work. It uses the same architecture as Claude Code, requires no terminal, and is available on paid plans (Pro, Max, Ultra, Team, and Enterprise). It is designed for complex, multi-step jobs that gain from access to files and from extended execution time. Its typical uses fall into four groups: file and document management, research and analysis, document creation, and data analysis.

*File and document management.* Given a request such as "Organize my Downloads folder by type and date," Claude can sort hundreds of files into categorized folders. It can also rename files in a batch so that they follow one pattern, such as YYYY-MM-DD formatting, and it can build a formatted expense report from receipts placed in a folder.

*Research and analysis.* Cowork can merge material from web searches, articles, papers, and notes into a coherent report or summary. From meeting notes, interviews, or lecture recordings, it can pull out themes, key points, and action items. A related use, personal knowledge synthesis, points the same skill at a person's own notes, journals, or research files, where Claude looks for patterns, themes, and connections the author might have missed.

*Document creation.* Rough notes or meeting transcripts can become slide decks, and messy inputs such as voice memos and scattered notes can become polished documents.

*Data analysis.* The fourth group covers statistics, charts, and the cleaning of datasets.

Claude can only read and write files in folders that the user has connected. Because it takes real actions there, its planned steps should be reviewed before it proceeds, especially when the files are sensitive.